# Decision guide: who handles this Claude for Government ticket?

A help desk supporting Claude Desktop connected to Claude for Government can route many tickets from the on-screen wording alone.

**The user can resolve it**

- A **Sign in again** button appears with text like **Couldn't verify your sign-in** or **Your session has expired**, or a previously set-up device opens to the sign-in screen. The Claude for Government session has ended, and the user signs in again.
- **Couldn't attach** appears with "files from this location are limited to 400MB". The file exceeds 400 MB and is in OneDrive or on a drive other than the main one. The user copies it to a main-drive folder that OneDrive doesn't sync, such as Downloads, and attaches it from there.

**Send it to the network team**

- Chat works and the organization has web search on, yet **Web Search** is not connected under **Plugins > Connectors** (**Customize > Connectors** on earlier versions) and **Connect** fails. The app reaches web search over HTTPS on the agency's Claude for Government host. A firewall or secure web gateway that filters by application may treat that connection as Model Context Protocol (MCP) traffic and block it, even with the host allowed.

**Send it to whoever manages Windows policy**

- **A Windows security policy is blocking Claude's workspace** appears on a Windows device. A Group Policy or MDM policy either assigns **Log on as a service** without the `NT VIRTUAL MACHINE\Virtual Machines` group or lists that group under **Deny log on as a service**.

**Treat it as advance warning**

- A notice says "Claude may stop connecting to some older servers", or a window is titled **Some servers may need an update**. Both are advance warnings, and the administrator follows the *Notice about older servers* guidance.